**When the job is simply adding test users**

Part of readying a Claude Console OAuth app for beta sign-up from a connector is settling who can sign in. In one case that comes down to putting the developer's test users on the app. To see whether this case applies, open the app's **Settings** tab and read **Who can link**: adding testers is the step when it says **Test users only**.